**Who exactly receives the deltas, and when?**

*Experienced with pub/sub systems. In Claude Managed Agents, are deltas queued for subscribers, or is it strictly whoever is listening?*

Nothing is held for later listeners. Event deltas (beta) are the incremental text previews of an agent's reply, and they go only to a stream connection that opted in with the `event_deltas[]` query parameter, for as long as it stays open. Timing matters too: if you establish the connection after a model request has started, you get no deltas for that in-flight event.

The rule is identical on both stream endpoints:

- `GET /v1/sessions/{session_id}/events/stream`
- `GET /v1/sessions/{session_id}/threads/{thread_id}/stream`

A late connection still gets the full text through the buffered `agent.message`, which is emitted when the model request completes.